After a logistics firm acquires a smaller carrier, its onboarding coordinator needs to confirm that the new company's domain was added to the list allowed for invitations to the Claude organization. Asking three administrators produced three answers. The Compliance API settles it. In the response of `GET /v1/compliance/activities`, a `ClaudeOrganizationSettingsUpdated` activity has an `updates` array, and an entry of type `allowed_invite_domains` records a change to the organization's allowed invite domains:

```json
{
  "type": "allowed_invite_domains",
  "previous_value": ["example.com"],
  "current_value": ["example.com", "example.org"]
}
```

Here `previous_value` is the list before the change and `current_value` the list after it, so comparing the two shows which domain was added or removed. Each field is optional and is either an array of strings or null, and a comparison script should check for null before it loops.